**Department and cost center scoping for smart reports**

Department and cost center are alternatives to groups for scoping a smart report, the Claude Enterprise analysis of how a team uses Claude. They are meant for cases where identity provider (IdP) groups don't map cleanly to functional teams. To use them, pass department and cost center from your IdP via SCIM, then filter the report on those fields instead of on groups.